**Q: In a Claude Code project, is the main chat watching everything the worker sessions do?**

No. A Claude Code project (Projects are in public beta) is made of one coordinating conversation, called the project conversation, and the threads it starts to carry out the work. The project conversation is a single long-running session in which Claude plays the role of Project coordinator. It takes whatever you send, decides which pieces become threads, and keeps track of every thread it launched. Its view of those threads is limited, though: the coordinator sees what each thread reports back, and it does not follow each step a thread takes along the way.